**Plumbing you can hand to the SDK**

Writing the loop that runs tools and sends results back to Claude is optional, because the Anthropic SDKs include the tool runner. Supplying nothing but storage for Claude's memory tool is possible with memory tool helpers, which manage its interface and loop. Having a summary (compaction) request sent once the present turn and its tool calls are done takes the tool runner compaction helper. Running your own code before every request goes out and after its response comes in calls for SDK middleware.